**Three teams, three kinds of records: assessing Claude prompt caching (Python)**

Each of three teams wanted to know how well prompt caching suited its Claude API traffic. Their records differed, and so did their methods.

The **support team** already logged `response.usage` on every request. It pulled one representative day and read off the cache hit rate, the balance of input to output tokens, and thinking-token spend. These were measurements, obtained without paying for a single extra API call.

The **search team** had request timestamps only. It simulated a TTL walk, where TTL (time to live) is the lifetime of a cache entry, and ran it once for every cache TTL its platform offered. The gap between the results for the shorter and longer durations gave the ceiling on what a longer TTL could gain for that team's real traffic.

The **reporting team** knew only its daily request count, so it used the Poisson fallback, `1 - e^(-lambda·TTL)`, where lambda must be in requests per second.

```python
import math

def walk_hit_rate(timestamps, ttl):
    ts = sorted(timestamps)
    hits = sum(1 for a, b in zip(ts, ts[1:]) if b - a <= ttl)
    return hits / len(ts)

def poisson_hit_rate(requests_per_day, ttl):
    lam = requests_per_day / 86400  # requests per second
    return 1 - math.exp(-lam * ttl)
```

Both functions take times in seconds. At 432 requests a day, lambda is 0.005. With a made-up TTL of 200 seconds, used only to show the arithmetic, the Poisson estimate is `1 - e^(-1)`, or about 63%. The search and reporting teams labeled their results as estimates, while the support team reported measured values.